After a two-week school holiday, a teacher reopens a conversation in a lesson-planning product and asks the agent to extend the worksheet it made last term. The agent reports that the curriculum repository is present but the worksheet is nowhere in its folder.

The product runs self-hosted Claude Managed Agents on Docker Compose. There, a session's files sit in its own `/workspace` volume, and the stack removes that volume 7 days after the last turn when the session is idle with no tool call waiting. The session can still continue, but it gets new clones of its attached Git repositories and none of its other files. The worksheet had never been pushed, so it was lost with the volume.

To avoid a repeat, the developer has the agent run `git push` or upload its output, and can lengthen the idle period with `CMA_SANDBOX_WORKSPACE_KEEP` in `.env`.